**Q: We deploy Claude Desktop with our own model provider. I assumed Cowork would still block `git push` and package publishing like it does for everyone else. Does it?**

A: No. When an organization deploys Claude Desktop with its own model provider, the admin's list of allowed hosts replaces Cowork's regular network settings, such as **Allow network egress** and **Domain allowlist**. In that deployment, Claude Desktop doesn't block uploads to `github.com`, `registry.npmjs.org`, `registry.yarnpkg.com` or `crates.io`, the hosts that are normally download-only for shell commands in a Cowork task. Your admin's list is what decides which hosts those commands can reach. Even where the download-only limits do apply, they aren't a security boundary for the virtual machine that runs the commands.